A product lead is buying an analytics tool and sees two unfamiliar flags in the legal review: "No IP indemnity" and "Subprocessor list not disclosed." She asks what she would actually be accepting. The stakeholder-summary skill in the commercial-legal plugin of Anthropic's claude-for-legal repository has a translation table that Claude uses to put such findings in business terms.

"No IP indemnity" is rendered as: "If someone sues us claiming this tool infringes their patent, the vendor isn't on the hook to defend us." "Subprocessor list not disclosed" is rendered as: "We don't know what other companies will have access to our data through them." The first tells her the vendor has no duty to defend her company in a patent claim over the tool. The second tells her the other companies with access to the data through the vendor are unknown.